HTTP 503 without an error code has a specific meaning on the Compliance API's project and file deletes for the new projects experience: the delete might have run in part or in full. An error code, when a response has one, appears in `error.details.error_code`, so the case here is a 503 with nothing in that field. Retry the delete as you would after a timeout. A 503 coded `deletion_not_run` or `organization_data_location_unknown` is a different condition.